**Migrating a few tools from `betaZodTool` to `betaTool()` because we already keep JSON Schemas elsewhere. Any behavior change to watch for?**

Yes, you lose runtime input checking. In Claude's TypeScript SDK, the tool runner (`client.beta.messages.toolRunner`) validates a `betaZodTool` input against its Zod schema before it invokes `run`. It performs no such validation for a tool defined with `betaTool()` and a JSON Schema.

After the migration, each `run` function has to verify its own input: confirm that required fields are present and that each value has the type you expect before acting on it. The gap matters when you stream, since the tolerant parser can let malformed input through, such as an object with a missing or mistyped field. With Zod the runner caught that case for you. With `betaTool()` the check belongs inside `run`.